**I batch my making by product. Am I right that the Order Management for Etsy plugin can group a list that way, and not only order by order?**

You are. The `packing-list` skill in the Order Management for Etsy plugin for Claude makes either a packing list or a production list from your Etsy orders, and it can group the list by order or by product. The list includes options, quantities and exact personalization. For batch work like yours, ask for a production list grouped by product. The same skill is meant for requests such as a pick list or packing slip text.